**Q: I opened a pull request against anthropics/claude-code-action from my fork, and none of the automated checks have started. Did I break something?**

Waiting is the usual state for a fork's pull request in that repository. According to the Claude Code Action contributing guide, CI checks on a pull request from a fork usually start only after a maintainer approves them.

Once they do run, expect a second difference: jobs that call Claude are skipped on pull requests from forks. The guide still asks contributors to ensure all CI checks pass, and it asks them to run `bun test`, `bun run typecheck` and `bun run format:check` themselves before pushing the branch.